**Isn't it inconsistent that model choice is an early step in one Claude cost procedure and the very last step in another? Looks like a mistake.**

The difference is deliberate and comes down to what you can measure. With an eval, you can detect that a stronger model at lower effort is the cheaper combination, so the eval-driven search explores model × effort (the two settings together) early.

Without an eval, a model swap is the riskiest change you can make. The no-eval checklist therefore puts it at the end, after caching, input trim, agent-loop hygiene, output, batch and effort. Use the order that matches whether your app has an eval.